Sherif Mansour, Atlassian's Head of AI, argued in Anthropic's case study on Atlassian that context is the most sustainable differentiation any company can have. His argument rests on an assumption: every customer, Atlassian included, has access to more and more intelligence every year, while the cost drops at the same time. He acknowledged that the word sounds abstract, and said that context is "really just the knowledge they have everywhere."